The Claude Cowork product guide from Anthropic states that Claude can work across three applications: Excel, PowerPoint and Word. As it moves from one of them to another, Claude carries context along. The guide gives the result in concrete terms: an analysis and the slide deck that presents that analysis can both happen within a single session.